Two features share one Claude API account at an online hardware store: a bulk job that tags a huge catalog with categories from a fixed list, and an agent that works through many steps to resolve supplier disputes. The owner wants both on the smallest Claude model.

The tagging job is the good candidate. The smallest model fits high-volume work with checkable outputs, and a category can be validated against the list. It does not fit long agentic loops such as the dispute agent.

Anthropic's measurements show the tradeoff. The smallest model answered knowledge questions at a fraction of the cost per question of the model one tier below Claude Fable 5.1, with markedly lower accuracy. The store should price the smallest model on the tagging traffic in cost per completed task, check results against an eval, and choose the agent's model separately.